**Writing a runbook: exact commands to push a settings change to self-hosted Claude Managed Agents on Kubernetes?**

There are three, starting from the top directory of the installed release's archive, not a newer one:

```bash
helm upgrade cma-server kubernetes/server/chart --namespace cma-server --wait
kubectl -n cma-server rollout restart deployment -l anthropic.com/role=server
kubectl -n cma-server rollout status deployment -l anthropic.com/role=server --timeout=5m
```

Extend the first command with every values file and `--set` value that your servers use now, because Helm can drop any you omit. The second restarts the servers, and the third reports whether they came up. Have the runbook treat a failed status as urgent: if the new servers can't start, the old ones hold the old settings only until they restart.